A production failure in a Zoom Team Chat integration can come from the wrong env file being loaded at runtime, even though the integration worked locally. The risk applies to split setups, where environment settings are kept in more than one file, as with this pair:

```
team-chat-api/.env
chatbot-api/.env
```

Both the warning and the example paths appear in the deployment troubleshooting guide for the team-chat skill of the partner-built Zoom plugin for Claude.